When Claude Code subagents edit files during a turn, those changes show up in the replay of the main turn, alongside the turn's other edits. A user who opens the pane with `/replay` sees them as steps there. The mod that behaves this way is Replay Theater, shared in anthropics/claude-code-playground for reviewing the last turn's edits one diff at a time.